The Binder Gauntlet developability reference (Anthropic's anthropics/life-sciences repository) finds charge patches on a binder design in three steps. It assigns +1 to K and R, +0.1 to H and −1 to D and E on exposed side chains, meaning those with relative SASA (solvent-accessible surface area) above 25%. It then clusters the exposed charged atoms by distance, for example by single-linkage at 6–8 Å. Finally it reports the largest positive and largest negative patch, each as a residue count and a solvent-exposed area in Å².